Reviewing one Ether payment, a junior analyst is puzzled that its holding account, revenue account and fee account seem to come from three different mappings. She had assumed each transaction follows just one.

In the Tres Finance ERP rule engine, as described by the `tres-erp-rule-suggestions` skill in the TRES Finance plugin for Claude Code, a transaction can match multiple rules, each setting different account fields. The engine accumulates accounts from all matching rules. A transaction might get its `inventory_account` from an asset rule, its `income_account` from a tag rule, and its `fee_account` from a wallet rule.

When several matching rules set the same account field, the more specific rule, meaning the one with more conditions, takes precedence over broader ones. The analyst's three sources don't conflict, because each fills a different field.